**Q: How do I attach a workspace to a federation rule in the Claude API, and see which workspaces a rule has?**

Use the rule's `/workspaces` path from the Claude API's beta reference. `POST` adds a workspace to the federation rule, and `GET` lists the rule's workspaces:

```
POST /v1/organizations/federation_rules/{federation_rule_id}/workspaces
GET /v1/organizations/federation_rules/{federation_rule_id}/workspaces
```

These are named Add Federation Rule Workspace and List Federation Rule Workspaces. Authenticate both with an OAuth access token that has the `org:admin` scope, because Admin API keys are not accepted. Such a token comes from running `ant auth login --scope org:admin` or from a workload identity federation rule.